**Lab notebook: four failures on the way to a first Managed Agents message**

Goal for the day: post a `user.message` event to a session in Claude Managed Agents over raw HTTP. The API is in beta, so each request carries `anthropic-beta: managed-agents-2026-04-01` along with `anthropic-version`.

*Attempt 1: 401 `authentication_error`.* My environment variable for the API key was empty. A 401 means that the key is missing or invalid.

*Attempt 2: 403 `permission_error`.* I borrowed a key from another project. The key was not rejected as invalid this time, but it had no permission for this operation. The two statuses point at different repairs: 401 concerns the key itself, and 403 concerns what the key may do.

*Attempt 3: 400 `invalid_request_error`.* With the right key, I posted the event as a bare object. A malformed request, or one without its required parameters, gets a 400. The SendEvents body is an object with an `events` array, and each event names its `type`:

```json
{
  "events": [
    {
      "type": "user.message",
      "content": [{ "type": "text", "text": "Hello" }]
    }
  ]
}
```

That body went through.

*Attempt 4: 413 `request_too_large`.* I pasted an enormous log dump into `text`. The shape was unchanged, but the body exceeded the maximum allowed size, which has its own error type.

All four were my mistakes. For a problem worth raising with Anthropic, such as a 500 `api_error`, the report should quote the `request_id` from the error body (it looks like `req_011CRv1W3XQ8XpFikNYG7RnE`), because that ID lets Anthropic follow the request end-to-end.